**Is there a formula for the ideal prompt length when tuning Claude for latency?**

*I'd love a target token count that I could hand to my team.*

Plan on finding the answer by testing, because the right balance might take some experimentation. Three things pull against each other when you tune a Claude API prompt for speed: prompt clarity, output quality and token count.

Lowering the token count in the prompt and the expected output makes responses faster. Removing too much can make instructions unclear, and since Claude lacks context on your use case, it might then miss inferences you intended. Try trimming unnecessary details and redundant information, check that performance stays high, and adjust from there until all three factors are acceptable for your application.